**Q: Zoom Accounts API: base URL? And where's the machine-readable spec?**

According to the Accounts reference in the Zoom plugin for Claude (`references/accounts.md` in the plugin's rest-api skill, in Anthropic's repository anthropics/knowledge-work-plugins), the base URL is `https://api.zoom.us/v2`. The canonical OpenAPI JSON for the Zoom Accounts API is published at https://developers.zoom.us/api-hub/accounts/methods/endpoints.json. The endpoint paths in the reference are written without the base URL, so a full request combines the two. Fetching chat metrics, for example, looks like this:

```
GET https://api.zoom.us/v2/metrics/chat
```

For authentication details, the reference points to a separate file, `authentication.md`.